**Python snippet to create a self-hosted Claude Managed Agents environment, and is there a special way to point sessions at it?**

Creation goes through the Python SDK's `beta` namespace:

```python
client = anthropic.Anthropic()

environment = client.beta.environments.create(
    name="self-hosted", config={"type": "self_hosted"}
)
```

The new environment has an ID of the form `env_...`. Sessions need no special handling: they reference it with `environment_id=env_...`, exactly as they would reference a `cloud` environment.

Creating the environment doesn't start any tool execution by itself. Two steps sit between creation and working sessions. Generate an environment key on the environment's page in the Console, then run a worker with `EnvironmentWorker.run()` or `ant beta:worker poll`.